**Q: In Claude Desktop on third-party (3P), the Claude tab's history on disk is split up by whichever account is signed in, right?**

No. The history is scoped by two values: the organization ID and the random device identifier in the `ant-did` file, which the app generates for the device and OS user account. Who is signed in to the app doesn't determine the scope.

You'll find the history in `local-agent-mode-sessions/` inside the application-data directory, which is `~/Library/Application Support/Claude-3p/` on macOS, `~/.config/Claude-3p/` on Linux, and normally `%LOCALAPPDATA%\Claude-3p\` on Windows. Each session of the Claude tab has one `local_<uuid>.json` file plus a working directory of its own.